Before recommending an add-on to his agency's analysts, an operations lead wants to know what actually comes with it. His team uses Botify for client sites, and he has found the Botify plugin in the Claude marketplace.

The plugin includes two skills. The first, `botify-mcp`, covers calling Botify MCP tools correctly and fanning a tool out with `batch_run`, which keeps lists of URLs or rows out of the conversation. The second, `botify-tables-sql`, covers querying Botify's data warehouse through the `tables_*` tools in BigQuery Standard SQL.

Both skills work through Botify MCP, the connection that, by Botify's description, links AI assistants directly to Botify. He can tell his analysts that one skill handles tool calls and bulk runs while the other handles warehouse queries, and point them to claude.com/marketplace/plugins/botify.